# Decision guide: does your JDK suit the Anthropic Java SDK setup you want?

Three separate things mention a Java version when a team adopts the Anthropic Java SDK for calling the Claude API. Treat them as three questions.

**1. Are you using only the main artifact, `anthropic-java`?**
Any JDK from Java 8 onward qualifies. That minimum covers the library's builder-style requests and its synchronous and asynchronous operations. A runtime older than Java 8 is not supported.

**2. Are you adding the client-side MCP helpers?**
These come in the add-on `anthropic-java-mcp`, which has a Java version requirement stated separately in the client-side MCP helpers guide. Meeting the core minimum of Java 8 does not settle the question for this add-on, so look its requirement up before committing. The add-on goes in next to the main artifact, which is where `AnthropicOkHttpClient` lives, and the two carry matching versions:

```kotlin
implementation("com.anthropic:anthropic-java:3.27.0")
implementation("com.anthropic:anthropic-java-mcp:3.27.0")
```

Cloud platform integrations are add-ons too and follow that same install rule: keep `anthropic-java`, and use one version for both.

**3. Do you want to paste Anthropic's examples unchanged?**
The examples are JDK 25 compact source files, recognizable by `void main()` with no enclosing class and by `IO.println()`. This is a matter of example syntax and places no demand on the SDK. An earlier JDK compiles the same API calls after two edits.

| Situation | What to do |
| --- | --- |
| Core SDK only | Run Java 8 or later |
| Core SDK plus `anthropic-java-mcp` | Check the add-on's own Java requirement too |
| Example code on a JDK before 25 | Use `System.out.println(...)` for `IO.println(...)`, and wrap the body in `public static void main(String[] args)` within a class |